**How the Anthropic Java SDK splits message types into two families**

The Anthropic Java SDK offers two routes to Claude's messages endpoint, and each route has a package of its own. Calls made through `client.messages()` are non-beta and work with the types in `com.anthropic.models.messages.*`. Calls made through `client.beta().messages()` go to the beta endpoint and work with the types in `com.anthropic.models.beta.messages.*`.

The non-beta package holds the request and response types. `MessageCreateParams`, `Model`, `Message` and `StopReason` are found there, along with the classes whose names begin with `StructuredMessage`. The beta package holds the types for the beta endpoint, most of which carry a `Beta` prefix: `BetaMessage`, `BetaStopReason`, `BetaContextManagementConfig`, `BetaMcpToolset` and `BetaRequestMcpServerUrlDefinition`.

One class breaks the prefix pattern. `MessageCreateParams` is defined in both packages under exactly the same simple name, so the name alone does not reveal which endpoint a piece of code is prepared for. The import line decides it:

```java
// for client.messages()
import com.anthropic.models.messages.MessageCreateParams;
```

```java
// for client.beta().messages()
import com.anthropic.models.beta.messages.MessageCreateParams;
```

The rule is to pick the client path first and then import the `MessageCreateParams` that belongs to it. A developer reading unfamiliar code can run the rule backwards: an import containing `.beta.messages` signals a request meant for `client.beta().messages()`, and an import without `beta` signals one meant for `client.messages()`.